**Q: Workspaces are split and tested. Walk me through the terms step for end-customer ZDR?**

A: This is step 2 of the path where end customers apply to Anthropic for zero data retention (ZDR) on Covered Models, and you do it once. Have an admin who can accept terms open Anthropic's Verification Portal and accept the **Platform Zero Data Retention terms**. Look for that exact name, because the Enterprise Frontier Safeguards terms don't replace them. If the Platform Zero Data Retention terms don't show, ask your account team. After acceptance, check that access is on. Leave every end customer's traffic where it is. Moving traffic to the ZDR workspace is step 6, which happens per customer after Anthropic approves them.